**When people say the Claude memory tool is ZDR and HIPAA eligible, what kind of request does that statement cover?**

It covers calls to the Messages API endpoint, `/v1/messages`, made with the `memory` tool. That pairing of endpoint and tool is the applicable scope for the memory tool's data handling terms. Two terms apply there. For zero data retention (ZDR), the tool is eligible, with restrictions for Covered Models. For HIPAA, it is eligible. The `memory` tool is the one that lets Claude create, read, update and delete files that persist between sessions. Your application runs those operations client-side, so you control where the files are stored and how long they are retained.